Every client campaign at an escape-room puzzle studio runs in its own workspace, a subdivision of the studio's Anthropic organization. The technical lead wants a one-page summary per workspace that shows who has access and how fast it may call Claude. Organization-wide lists answer neither question.

The Admin API nests two resources under a workspace, and its REST paths, Python accessors and `ant` CLI commands all reflect the nesting:

| Resource | REST | Python | CLI |
| --- | --- | --- | --- |
| Members | `/v1/organizations/workspaces/{id}/members` | `client.beta.organization.workspaces.members` | `ant beta:organization:workspaces:members` |
| Rate limits | `GET /v1/organizations/workspaces/{id}/rate_limits` | `client.beta.organization.workspaces.rate_limits` | `ant beta:organization:workspaces:rate-limits` |

Members offer `add`, `list`, `update` and `remove`, and rate limits offer `list`. The CLI spells the second resource with a hyphen, while REST and Python use an underscore. The rate-limit list is paginated, so the summary script has to page through it instead of assuming one response.